A freelance developer has been hired to put live video calls inside a client's iPhone app, built on Zoom's technology, and she wants a short Swift sample to start from before reading a large set of documentation.

One such sample ships with the Zoom plugin, a Claude plugin for planning, building and debugging Zoom integrations. The plugin is kept in the GitHub repository anthropics/knowledge-work-plugins under `partner-built/zoom-plugin`. Its README says it helps choose the right Zoom surface, shape implementations, debug failures and route into the right Zoom references without making the user read the whole doc tree first.

The plugin's video-sdk skill contains the example she needs, titled "iOS Session Join Pattern" and written in Swift. Inside the plugin directory the file is at:

```
skills/video-sdk/ios/examples/session-join-pattern.md
```

It holds one function for joining a session, followed by two notes on media start and token expiry.